**Q: Our team is split between Linux and Windows. Which terminal does a `claude-cli://` link open on each?**

A `claude-cli://` URL is a Claude Code deep link, and its handler launches Claude Code in a terminal emulator it detects, following a different order on each platform.

On Linux, the handler honors the `$TERMINAL` environment variable first, then `x-terminal-emulator`, then a list of common emulators. Since `$TERMINAL` comes first, it is the variable to set when you want a particular terminal.

On Windows, the handler prefers Windows Terminal, then PowerShell, then `cmd.exe`.

This applies once Claude Code has registered the handler on the machine, for example after you send a message in an interactive `claude` session.